**Q: We're thinking of putting the whole group on free Standard seats in the Claude Team plan for scientists. I assume free means stripped down, so no Claude Code and no SSO?**

That assumption is mistaken. Every seat on the Claude Team plan for scientists, Standard or Premium, includes everything in Claude Team. That covers Claude Science, Claude Code and Claude Cowork, along with central billing and administration and single sign-on (SSO). What Premium seats add is capacity: five times more usage and higher limits for long-running analyses. One setup step applies to Claude Science, which an Owner or Primary Owner needs to turn on in Organization settings > Claude Science.